**Q: New to Claude here, and I've never touched a connector. How do I hook up Scholar Gateway for my own use?**

Scholar Gateway (Beta) is a remote connector from Wiley that lets Claude draw on relevant snippets of scientific research papers. As an individual Claude user, you connect it like this:

1. Go to Settings > Connectors.
2. Click "Connect".
3. Follow the instructions to authenticate with your Wiley account.

Have your Wiley account ready, because access depends on a Wiley subscription. If you already subscribe to Wiley journals, you will need to upgrade after a trial period to allow AI access. If you don't, you will need to subscribe, subject to a trial period.